`clear_at: "next_user_message"` marks a `role: "system"` entry as turn-scoped, guidance for one turn only in the Claude Messages API on select models. It needs the beta header `mid-conversation-system-clear-at-2026-08-21`.

```json
{"role": "system", "clear_at": "next_user_message", "content": "Keep this reply to two sentences."}
```

The message holds text and nothing else: `tool_addition`, `tool_removal`, `output_config`, and `cache_control` are all disallowed on it. After it clears, later requests must still include it in `messages`, identical byte for byte.